**The Not in effect label in Claude Tag**

**Not in effect** appears beside a person in the list behind **Add managers** on a Claude Tag channel's page. It marks someone who was added directly as a channel manager, a person who configures Claude for an assigned Slack channel, but whose access level doesn't support the role. The channel manager role works only on the **Custom roles** access level. Changing the member's level on the Members page puts it into effect. If an identity provider manages access levels, the Members page can't change them, so map an identity provider group to **Custom roles** instead.